**What Anthropic's measurements say about prompting advisor calls**

Some executors underuse their advisor. In the Claude Messages API's advisor tool, a beta feature enabled with the `advisor-tool-2026-03-01` header, the executor is the lower-cost model doing the task and the advisor is the stronger model it can consult. One remedy is a mid-conversation nudge: an extra user message reminding the executor to call the advisor. Anthropic's tests show that its value depends on which executor receives it and on how that executor already behaves.

Model family is the first variable. The technique is aimed at Haiku executors, and on Claude Haiku 4.5 it added about 7 percentage points to task pass rates. Opus executors went the other way, losing a little, so they should not be nudged. A developer with an Opus executor gains nothing from copying a reminder out of a Haiku agent.

Existing behavior is the second variable. On one browse workload, the executor called the advisor in 86 percent of cases without any prompting. Nudging it at turn 2 increased advisor use further and cost nothing in task performance. That result describes a single workload, though, and an early reminder can also trigger a call before the executor has gathered context, displacing one that would have come at a better moment.

The practical method is therefore to measure first. Run the agent with no nudge and note the turn of its first advisor call. If the executor calls reliably, typically from turn N onward, choose a `NUDGE_TURN` (the assistant turn before which the reminder is inserted) larger than N. An executor that habitually consults at turn 4 would get a `NUDGE_TURN` of 5 or later, so that the reminder reaches only the runs that missed their usual call.